Arjun wrote a script that opens a connection to a running Claude Code session, spends a minute gathering test results, and only then sends its message. After an update, the connection is already closed by the time the script tries to write.

The cause is a change in Claude Code 2.1.243. The cross-session messaging inbox socket, where messages for a session are posted, now closes any connection that sends no complete line within 30 seconds. Arjun's script stayed silent longer than that, so it was cut off.

The changelog's advice is that scripts posting to the socket should connect once their data is ready. Arjun reorders his script to gather the results first, then open the connection and send a complete line well within the 30 seconds.